A staff scientist at a sequencing core has flagged low signal as the most probable threat to her new method. Her instinct is to patch it and move on.

Phase 2 of the Adversity Response Planning skill in Anthropic's Bio-Research plugin, named Upgrade Opportunities, asks for more. For each failure mode rated high in likelihood or high in impact, it poses two questions. The first is how to fix the problem and also make the project better. The skill contrasts "Get it working" with "Use this as opportunity to improve the approach". The second is what skill solving it would develop: computational (learning a new analysis method), technical (mastering a challenging technique) or conceptual (reasoning through biological complexity). These questions match the two valuable outcomes the skill sees in adversity, an upgraded project and a more capable researcher.